An identity engineer planned to write a second script that would take every account event from Claude and look up which employee it concerned. With the Claude for Government Compliance API, the endpoint that streams administrative audit events to a SIEM (a security log platform), that script is unnecessary. Every event whose type begins with `user.` has two top-level fields that identify the person the event is about:

```json
"user_id": "usr_00000000-0000-0000-0000-000000000000",
"user_email": "person@agency.example.com"
```

`user_id` is the Claude for Government user ID, written in the same `usr_` format as `actor.user_id`. `user_email` is the address the user had at the time of the event. The engineer can have the SIEM match these fields to people in the agency directory without a separate lookup.